Claude Platform on AWS draws on its own capacity pool. That pool is separate from the capacity of the first-party Claude API and also separate from that of Amazon Bedrock. Customers are not limited to a single platform: they can run workloads on more than one and fail over between them.